Read-only workspace geo settings shape how an application keeps inference in the US on Claude Models on Google Cloud (Anthropic managed). Since those settings can't be edited, the choice moves into the code that sends requests: every call states the US location itself, and any call that leaves it out runs with the `"global"` default. US-only calls are billed at 1.1x the price. The field that carries the choice is `inference_geo`, sent as `inference_geo: "us"`.